**I added replay protection to my MCP gateway that rejects any JWT whose `jti` it has seen before. Is that OK for agent identity tokens from self-hosted Claude Managed Agents?**

Drop that rule for these tokens, because a receiver should accept a repeated `jti`. The Managed Agents server signs a new agent identity token, a short-lived JWT naming the agent, per tool listing or tool call, not per request. A single listing or call can take several requests, and they carry the same token.

A gateway that refuses the second appearance of a `jti` would therefore turn away legitimate requests in the middle of an operation. Base acceptance on the required checks: the signature, `iss`, `aud`, `exp`, `iat`, `typ`, `token_use`, and an access rule for `agent_id`.